**Writing the code that reads Claude's token**

Lena is a developer at a veterinary clinic chain, writing the service that will accept Claude's calls from Slack. Before she starts, she needs to know what kind of proof will arrive, how long it stays good, and how it names the caller.

With Claude Tag's Federated agent access, Anthropic issues an identity token for Claude's agent identity. The token is a JSON Web Token (JWT) signed by Anthropic, and it's valid for 10 minutes. Its subject names the organization and the agent in this form:

```
wimse://identity.anthropic.com/org/<your organization ID>/agent/<agent ID>
```

Its audience names the destination, which for Lena is the gateway she's building. Her code should verify the signature, issuer, audience, expiry and subject. The subject check is required, since every Claude Tag organization's tokens come from the same issuer.